**Is Rising Academies' Rori basically a multiple-choice quiz bot on a phone?**

No. Rori, the student-facing math tutor from Rising Academies, combines pre-written lesson plans with dynamically generated conversations, and it accepts open-ended responses. Anthropic's case study on Rising Academies says that within Rori, Claude evaluates those responses and recognizes correct answers despite varied formatting. This accommodates the diverse ways that students express their thoughts and solutions. The case study states that the approach makes the learning experience more effective than traditional multiple choice formats, and it calls the feature "intelligent answer interpretation."